**Strange one: an old session still replies, but GitHub, Jira and our wiki MCP tools all vanished together, with three errors each turn. Triple outage?**

Check with your organization admin first. In Claude Managed Agents (beta), that pattern matches the MCP connector being turned off in the Claude Console. Sessions that already exist aren't ended. They continue without their Model Context Protocol (MCP) tools, and at the start of every turn they emit one `mcp_connection_failed_error` per MCP server, so three servers yield three errors. The same error type also covers network errors, timeouts and non-authentication HTTP failures, so the type alone doesn't settle the cause. If you run on Amazon Bedrock, rule the setting out: it isn't available there.